**Joining a team that already self-hosts Claude Managed Agents**

A new engineer whose Claude Console organization already has self-hosted Claude Managed Agents access gets to it in two steps, signing in to the Claude Console and switching to that organization. Someone who isn't a member of any such organization has to ask for access first. The contact for that request is the Anthropic account team.